# How to build a history of one security control's attestation

The Claude Compliance API records updates to an organization's security control attestations as `org_security_control_attestation_updated` activities. They cover attestations that an administrator recorded, changed, renewed or cleared, plus those that ended automatically.

1. **Fetch the activities.** Keep paging until `has_more` is `false`.

   ```
   GET /v1/compliance/activities?activity_types[]=org_security_control_attestation_updated
   ```

2. **Select the control.** Keep the activities whose `control` string matches the identifier of interest, such as "oauth_conditional_access".

3. **Label each event by `action`.** Use `attested` for an attestation recorded where the control had none, `changed` for a replacement, `renewed` for a repeat save with the same status (which may also show up as `changed`), and `cleared` for removal by an administrator. `lapsed` is the action that no administrator took: the attestation was ended automatically. The sixth value, `unspecified`, is unused and never appears on a recorded activity.

4. **Show what was attested.** `status` and `previous_status` share four values. With `completed`, the administrator attested that the organization meets the control. With `control_failed`, the attestation is that it does not. With `accepted_risk`, the organization accepts the risk of not meeting the control. The fourth value is `unspecified`.

5. **Treat automatic endings with care.** A `lapsed` activity may be recorded later than the change that actually ended the attestation. In addition, not every change capable of ending an attestation was followed by a `lapsed` activity, so a history without one does not prove that no such change occurred.